**Is there a quick way to tell which telemetry destination actions are account-wide? I keep looking each one up.**

Check the name for `Account`. Claude Platform on AWS defines nine telemetry destination IAM actions, and these seven are account-scoped:

```text
CreateAccountTelemetryDestination
GetAccountTelemetryDestination
ListAccountTelemetryDestinations
UpdateAccountTelemetryDestination
DeleteAccountTelemetryDestination
TestAccountTelemetryDestination
ListAccountTelemetryDestinationWorkspaces
```

Grant them with `Resource: "*"`, because a workspace ARN on them has no effect. The last one is easy to misread: it ends in `Workspaces`, yet it is account-scoped like the others. The remaining two actions, `AddTelemetryDestinationWorkspace` and `RemoveTelemetryDestinationWorkspace`, are the exceptions and apply to the workspace named in the route.